**"Return to Step N" instructions in Agent Skill workflows**

A "return to Step N" instruction is a line in the last step of an Agent Skill workflow, the ordered procedure written in `SKILL.md`. It tells Claude which earlier step to resume from if the final check does not pass. Anthropic's two examples name different targets. PDF form filling goes back to Step 2, where the field mapping is created, and research synthesis goes back to Step 3, where claims are cross-referenced.

```markdown
If verification fails, return to Step 2.
```

```markdown
If citations are incomplete, return to Step 3.
```